**Do I need to start a new Claude Managed Agents session every time the agent needs another file? I'm using the PHP SDK.**

No. An open session can take an additional file as a resource, meaning an item attached to that session. Call `add` on `$client->beta->sessions->resources`, with the session ID first and then two named arguments, `type: 'file'` and `fileID:`. Here `$file` is a file you have already uploaded with `$client->files->upload()`.

```php
$resource = $client->beta->sessions->resources->add(
    $session->id,
    type: 'file',
    fileID: $file->id,
);
echo "{$resource->id}\n"; // "sesrsc_01ABC..."
```

The returned object is a session resource with an ID of its own. That ID starts with `sesrsc_`, as in "sesrsc_01ABC...". Keep it if you plan to detach the file later, because the detach call takes the resource ID.